**Changing, testing and removing Claude Platform telemetry destinations**

*So I added a destination for OpenTelemetry API tracing and now I want to change it. Do I have to delete it and start over? And can I try it out somehow?*

You don't need to start over, because the Claude Platform telemetry destinations API has an update request, and it has a test request as well. A telemetry destination is what you add to set up OpenTelemetry API tracing. The full set of requests is create, list, update, delete and test, and they cover telemetry destinations and their workspaces. The reference sits under the beta organization endpoints and lists every request field:

```bash
curl https://platform.claude.com/docs/en/api/beta/organization/telemetry_destinations.md
```

That URL ends in `.md`, so the command returns the reference as Markdown.